**Q: I came across something called Kepler in the Claude marketplace. What is it supposed to do?**

Kepler is a plugin in the Claude marketplace that links your Kepler account to Claude. The listing sums up its purpose in one line: "Connect your Kepler account for sourced financial analysis and model building." That covers two kinds of work. The first is answering questions about public company financials, with citations for the numbers. The second is building financial models, which come back as Excel workbooks you can download. Because the plugin works by connecting a Kepler account, that account is what you bring to it. The marketplace page has an "Add to Claude" link for adding the plugin.